**Q: My script for a custom Claude hillclimb page builds trace links from case ids and opens whatever file a `ref` field points to. Do I need to validate those?**

Yes. A path that comes out of the eval data, such as an id or a `ref`, is data like everything else. Your script may read it, inline it or link to it only when it is a regular file and resolves to a location inside the flow directory, the folder holding the run (for example `.claude/hillclimb/<flow>/`). For an inputs review page, the boundary is instead the directory that the inputs came from.

Refuse four kinds of path: symlinks, anything containing `..`, absolute paths, and URLs. The check applies to plain links as well as to files whose contents you read or embed.